One analyst on Henrik's team needs far more conversations with Claude than usual during a product launch. Henrik, the finance manager, is willing to pay for more but refuses to face an open-ended bill.

According to Anthropic, Claude seats on the Team and Enterprise plans include enough usage for a typical workday. When teams need more, admins can enable extra usage for individual users, billed at standard API rates. Admins also control the maximum amount that each user can spend on extra usage. Anthropic's reasoning is that users get flexibility and admins get predictable billing. In Henrik's case, the plan admin turns on extra usage for that one analyst and sets a maximum spend for her, so the added cost has a known ceiling.